# How to set up and run a Claude Code session in Claude Desktop from the keyboard (macOS)

These steps use macOS keys in the **Code** tab of the Claude Desktop app.

**1. Pick where Claude runs.** On the new session screen in the current layout, hold Cmd+Option and press a digit from 1 to 9 to choose an environment. Cmd+Option+0 brings up the **New environment** dialog instead.

**2. Set permission mode, model and effort.** Each has its own menu: Cmd+Shift+M for permission mode, Cmd+Shift+I for the model, and Cmd+Shift+E for effort. With a menu open, a number key from 1 to 9 selects an item. Don't use Shift+Tab for permission modes here, because it cycles them in the terminal's interactive mode but not in Desktop.

**3. Open the panes you need.** Cmd+Shift+D shows or hides the diff pane, and Ctrl+\` does the same for the terminal pane. Cmd+Shift+B toggles the Browser pane, and Cmd+Shift+S lets you select an element in it. For a question that shouldn't derail the session, Cmd+; opens a side chat. Cmd+\ closes whichever pane has focus.

**4. Check the context window.** Type this in the prompt box:

```
/context
```

A per-category breakdown of this session's context window prints in the chat, in either the current or the earlier layout. With the mouse, the current layout gives a category view through the context meter under the prompt box, or through the **Context** card when the session details panel has one. The earlier layout shows context usage in the popover of the usage ring beside the model picker.